**Auto mode: general availability**

Auto mode is generally available in Claude Code for all users, according to an update that Anthropic dated July 10, 2026. It is the permissions mode in which Claude makes permission decisions on the user's behalf while safeguards monitor actions before they run. When it was first announced on March 24, 2026, auto mode was a research preview on the Team plan.